Skipping the back end and calling the Claude API from a webpage exposes the key: whoever uses the page can read it. The call is also a cross-origin (CORS) request, and certain organization and workspace settings, including legacy zero data retention (Legacy ZDR) and HIPAA readiness, block browser requests whichever header they carry. Where no such setting applies, the API still has one condition before it accepts the call. The request must include this header:

```
anthropic-dangerous-direct-browser-access: true
```